**Are Claude Managed Agents versions like Git commits, where I get a hash and can amend the last one?**

They are simpler and stricter than that. An agent version is a sequential integer rather than a hash: the numbering starts at 1 and goes up by one each time a `POST /v1/agents/{id}` update changes the agent. There is no equivalent of amending. Every version is immutable and the history is append-only, so a past version can never be edited. If your agent is at version 3 and you want to correct something in it, you send another update, which produces version 4 and leaves version 3 exactly as it was. An update that changes nothing adds no version.